**Writing the default branch of a link-status parser**

A switch statement over a Linked billing customer's status needs a default branch that neither crashes nor guesses "linked" or "unlinked". In the Claude Platform OAuth beta, the status check can hand back values your code has never seen. If the reason a connection ended is unfamiliar, file it under `other`; that reason is read from `last_revoked_reason.type`. If the state of the connection is `null` or has a `type` you can't match, call it unknown; that state is read from `connection_status`.